Medication is a FHIR R4 resource with no required fields, according to the resource examples reference of the `fhir-developer` skill in Anthropic's Claude for Healthcare plugin. The skill's sample uses two coded elements. The drug goes in `code` with RxNorm, and the `form` is given as SNOMED CT `385055001`, displayed as Tablet:

```json
{
  "resourceType": "Medication",
  "id": "123",
  "code": {
    "coding": [{"system": "http://www.nlm.nih.gov/research/umls/rxnorm", "code": "1049502", "display": "Acetaminophen 325 MG"}]
  },
  "form": {
    "coding": [{"system": "http://snomed.info/sct", "code": "385055001", "display": "Tablet"}]
  }
}
```